**Error reporting changes in Claude Code 2.1.33**

Claude Code 2.1.33, released on February 6, 2026, changed two kinds of error reporting. Errors caused by invalid managed settings began to be surfaced. Messages for API connection failures were improved to show the specific cause, for example ECONNREFUSED or SSL errors, where they had previously shown a generic "Connection error".